In the Legal Builder Hub cold-start interview (anthropics/claude-for-legal), three answers shape which skills a user is shown. Practice area is the primary key that maps to the starter pack, the initial set of recommended skills, and it feeds `/legal-builder-hub:related-skills-surfacer`. Industry, offered as tech, healthcare, finance or other, narrows the starter pack and filters results in `/legal-builder-hub:registry-browser`. The task the user does most lets the surfacer nudge them when the community has a skill for what they are doing.